An Enterprise admin who wants to give a legal team Claude's legal tooling turns it on in workspace settings. The place where it is available is Claude Cowork, and Anthropic's Claude changelog states that it is open source. The tooling in question is Claude's set of more than 20 legal MCP connectors, which reach software that legal teams rely on, and its 12 practice-area plugins.